The operations manager of a moving company hands a developer a credential, saying that it is the one used to manage their Anthropic organization. The developer plans to drop it into a new quote estimator that asks Claude to turn customers' room descriptions into packing lists.

That is the wrong kind of key for the job. Claude Platform has two kinds. An Admin API key manages an organization, which is what the manager's key does. A Developer API key is the secret that lets code call Claude, which is what the estimator needs.

The developer creates a Developer API key with **Create key** on the Claude Console's API keys page, `platform.claude.com/keys/api-keys`, provided that his role allows it. He then sets it where the Claude SDK and the CLI read it:

```bash
export ANTHROPIC_API_KEY="sk-ant-..."
```